Now and then an auction house's cataloguing assistant stalls after reconnecting. The agent is waiting for a lot lookup that the client never saw, because the request arrived in the gap between fetching old events and subscribing to new ones.

With Claude Managed Agents (beta), the order of those two calls closes the gap. Open the live stream first and list the history second, as Anthropic's TypeScript reference custom tool loop does:

```typescript
stream = await sessions.events.stream(session.id);
for await (const event of sessions.events.list(session.id)) track(event);
for await (const event of stream) track(event);
```

`sessions` is the SDK client's `beta.sessions`. The two sources can now overlap, so both pass through one `track` function whose first line filters duplicates:

```typescript
if (!("id" in event) || seen.has(event.id)) return;
```

Events without an `id` are skipped, and so are events whose ID is already in the `seen` set. The lot lookup is neither missed nor handled twice.